`span.outcome_evaluation_end` reports how an evaluation cycle finished for an outcome, a rubric-graded end result, in Claude Managed Agents (beta). It is emitted after the grader has evaluated one iteration, and also when the session is interrupted while an outcome is active. The `result` field holds the verdict, `explanation` holds the grader's text, and `usage` holds token counts:

```json
"usage": {
  "input_tokens": 2400,
  "output_tokens": 350,
  "cache_creation_input_tokens": 0,
  "cache_read_input_tokens": 1800
}
```